An events company is sketching an agent that checks venue calendars and totals up catering costs. On the whiteboard, one box is still empty: when Claude decides that a lookup or calculation is needed, who actually carries it out?

That box is tool execution, and its owner depends on the Claude build path. Developers on the Messages API run their own tools, together with their own infrastructure and a self-written agent loop (the code that moves the agent from one step to the next). The Claude Agent SDK provides tool execution, though it happens in a process the developer operates. With Claude Managed Agents, Anthropic hosts tool execution, as well as the agent loop and runtime.

The events team can label the box "ours" for the Messages API, "provided, in our process" for the Agent SDK, or "hosted by Anthropic" for Managed Agents.